**Indexing in ConvertYUV420ToRGB**

`ConvertYUV420ToRGB`, the pixel-by-pixel converter in the Linux Video SDK guide of the partner-built Zoom plugin (Anthropic's knowledge-work-plugins repository), computes three positions for the pixel at column `x` and row `y`: one into the Y plane, one shared by the U and V planes, and one into the RGB output. It casts each `char` buffer value to `unsigned char` on reading.

```cpp
int yIndex = y * width + x;
int uvIndex = (y / 2) * (width / 2) + (x / 2);

int Y = (unsigned char)yBuffer[yIndex];
int U = (unsigned char)uBuffer[uvIndex];
int V = (unsigned char)vBuffer[uvIndex];

int rgbIndex = yIndex * 3;
```